A finance analyst at a software firm learns that the docs team is adopting a documentation platform that uses Claude. The firm already gets invoices from Anthropic, and he asks whether the Claude usage inside the new tool can be billed by Anthropic too.

The platform is Mintlify, and it supports linked billing, a feature that is in beta. Its Claude Marketplace listing gives one condition: Anthropic must bill the customer's Claude Platform organization directly. A customer who meets that condition can link the organization in Mintlify, and Anthropic then bills the customer for the Claude usage there. The analyst's first step is therefore to confirm that Anthropic bills the firm's organization directly. Linking covers the Claude usage; any subscription that Mintlify charges is billed separately, and some credits can't be used.